Catching errors in real time, completing code and formatting it automatically are the three benefits that one Claude plugin marketplace listing promises for C/C++ projects in Claude Code. They are delivered by integrating clangd, which is the official language server of LLVM/Clang and must already be installed on the machine. The plugin whose listing makes this claim is Clangd LSP.